`agents/spreadsheet-analyst.md` defines the agent in Anthropic's assistant-ui Managed Agents quickstart, and its toolset sets `bash` to `permission_policy: always_ask`. When the analyst reaches for the shell, the session does not run the command. It emits the `agent.tool_use` event and then parks, meaning it goes idle until the request is answered:

```
session.status_idle { stop_reason: { type: "requires_action", event_ids: ["sevt_..."] } }
```